Declaring an old and a new version of Claude's computer use tool side by side in one request isn't allowed. A request whose `tools` array holds a `computer_20251124` entry, or any other tool with the name `computer`, can't also hold the `computer_toolset_20260801` entry. When migrating to the toolset, replace the `computer_20251124` entry, and remove or rename a custom tool called `computer`.